**Limiting who can change organization-level Claude Code settings**

A single edit to Claude Code server-managed settings can reach every user in a Claude for Teams or Claude for Enterprise organization, so only trusted people should be able to make such edits. Server-managed settings are configured centrally in the claude.ai console and delivered to Claude Code from Anthropic's servers. The ability to manage them comes with a role in the Claude organization, and the roles that have it are **Owner** and **Primary Owner**.